Kwame has three credentials from his Zoom Server-to-Server OAuth app and wants his logistics firm's backend to open a live event stream. The connection needs an access token, and he doesn't know how to trade the credentials for one.

The `setup-zoom-websockets` skill in the partner-built Zoom plugin for Claude shows the request. He sends a POST to `https://zoom.us/oauth/token` with form-encoded parameters `grant_type=account_credentials` and `account_id`. The `Authorization: Basic` header holds `CLIENT_ID:CLIENT_SECRET` encoded in base64, and the token returns in the response's `access_token` field.

```javascript
const credentials = Buffer.from(`${CLIENT_ID}:${CLIENT_SECRET}`).toString('base64');

const response = await axios.post(
  'https://zoom.us/oauth/token',
  new URLSearchParams({
    grant_type: 'account_credentials',
    account_id: ACCOUNT_ID
  }),
  {
    headers: {
      'Authorization': `Basic ${credentials}`,
      'Content-Type': 'application/x-www-form-urlencoded'
    }
  }
);

return response.data.access_token;
```

Kwame then places that token in the WebSocket URL.